**Browser use tool vs. computer use tool: same thing?**

*I assumed "browser use" was just a new name for Claude's computer use tool. Am I wrong?*

They are two separate tools, and they give Claude different things to work with. The browser use tool is about webpages: through it, Claude navigates, reads pages and interacts with them. The computer use tool is about a desktop: through it, Claude receives screenshots and acts with the mouse and keyboard.

The Anthropic Python and TypeScript SDKs reflect that split with two toolset classes, one for the browser and one for the computer, each in beta. A task such as opening a site and reporting its heading fits the browser use tool. Clicking through a desktop application fits the computer use tool.